**400 after adding `updated_at.gte` to a default listing**

*The Compliance API remote session list worked until I added that one parameter. Why?*

The `updated_at.*` filters work only together with `order_by=updated_at`, and the default is `order_by=created_at`. Add the ordering parameter.

A second rule then applies to `GET /v1/compliance/apps/sessions/remote`: with `order_by=updated_at`, `organization_ids[]` is the only other filter allowed. Remove `created_at` ranges, `user_ids[]`, and `project_ids[]` from the request. Breaking either rule returns a 400.

Requests ordered by `updated_at` also have a rate limit of their own, so handle 429 Too Many Requests responses in your poller. The endpoint is for Claude Enterprise organizations and needs the `read:compliance_user_data` scope.